Parallel tool use in the Claude API comes with no prescribed execution order. When one assistant turn contains several `tool_use` blocks (Claude's requests to run tools), the developer decides how to run them. The calls can run concurrently, for example with `Promise.all` or `asyncio.gather`. They can also run sequentially in the order they appear, or in any combination that suits the tools. The computer use tool and the browser use tool are exceptions that require sequential runs.